"Unconfirmed" and "not supported" are separate answers to the question of whether a Claude feature works on a provider platform. Not supported is a definite no. Unconfirmed says only that the feature had not been verified in either direction when the availability was recorded. Two further statuses complete the set: GA, for generally available features, and beta. Web search on Amazon Bedrock is an example of not supported, while token counting for Claude Fable 5.2 on Bedrock is an example of unconfirmed.